A full-stack freelancer building an insurance enrollment site has placed a "need help" button on the form and now has to make clicking it begin a live session with an agent. The Form Completion Assistant quick start in the partner-built Zoom plugin, from Anthropic's knowledge-work-plugins repository, does it in two moves. The click handler POSTs to a server endpoint, `/api/form-assistance-token` in the example, sending `role: 1`, the form type, the current step and a user ID. It then passes the returned token to `sessionRef.start`, where `sessionRef` holds the session object stored after the Zoom Cobrowse SDK initialized.

```javascript
const response = await fetch("/api/form-assistance-token", {
  method: "POST",
  headers: { "Content-Type": "application/json" },
  body: JSON.stringify({
    role: 1,
    formType: "loan_application",
    currentStep: currentStep,
    userId: getOrCreateUserId()
  })
});

const { token } = await response.json();
sessionRef.start({ sdkToken: token });
```

The sample's form type is `"loan_application"`.